**Q: Need a curl command to pull an MCP tunnel from the Claude API. How do I pass my key?**

Send the API key as a Bearer token in the `Authorization` header. This request calls Get Tunnel, which fetches a tunnel by ID:

```bash
curl https://api.anthropic.com/v1/tunnels/$TUNNEL_ID \
    -H 'anthropic-version: 2026-10-21' \
    -H 'anthropic-beta: mcp-tunnels-2026-06-22' \
    -H "Authorization: Bearer $ANTHROPIC_API_KEY"
```

Set `TUNNEL_ID` to the tunnel's `tnl_...` ID and `ANTHROPIC_API_KEY` to your key. The `Authorization` line uses double quotes so that the shell expands the variable. Keep the `anthropic-beta: mcp-tunnels-2026-06-22` line, because the Tunnels API requires it. That API is in research preview and may change without a deprecation period.